A developer is building a desktop coding assistant on the Claude API. While Claude runs a test suite through a tool, the programmer types "skip the slow tests," and the app has to deliver those words without waiting for the task to end.

The words belong in the user message that carries the `tool_result` blocks, the blocks that return tool output to Claude. Add them as a text block after the last `tool_result` in that message.

Timing matters too. Add the text before that user message goes out for the first time. On models with preserved thinking, such as Claude Opus 5.6, changing an earlier message can make the thinking after it invalid. The request then fails the prefix check, which tests whether what came before a thinking block is unchanged, and it can get a 400 error.